A farmland-leasing cooperative holds 4,000 agreements, some two pages long and some two hundred. Its only developer must tell the board what summarizing them with Claude Opus 5.6 will cost, and one test run feels like thin evidence.

A single run is unreliable because output length varies by document and from run to run. Anthropic's recommended method for estimating Claude summarization cost has three steps:

1. Summarize a few of your own documents through the Claude API.
2. Multiply each response's token counts by the model's rates on the Pricing page. Claude Opus 5.6 costs $4.00 USD per million input tokens and $20.00 USD per million output tokens.
3. Average those costs and scale the average to your number of documents.

For the cooperative, the last step is the average cost per agreement times 4,000.